**Access control (IAM)** on the key itself, not on the vault, is the Azure portal tab where Anthropic receives access for Claude's customer-managed encryption keys (CMEK) with Azure Key Vault. Open your vault, select **Keys**, open the key, and on that tab click **Add > Add role assignment**. Select **Key Vault Crypto Service Encryption User** on the **Role** tab, pick the `anthropic-cmek-client-us` service principal on the **Members** tab, and finish with **Review + assign**.